**`depends_on` of `transcripts_and_review`**

The `depends_on` list of `aws_iam_role.transcripts_and_review` holds two entries in the Amazon S3 Terraform setup file for Enterprise Frontier Safeguards (EFS): the bucket policy and `aws_iam_role.anthropic`, the resource behind the five roles for retained data.

```hcl
depends_on = [aws_s3_bucket_policy.retention, aws_iam_role.anthropic]

name = "anthropic-efs-${local.role_digest}-${each.key}"
```

As a result, destroying those five roles takes the transcripts and review roles with them. The `name` line is identical in both resources, so all seven roles follow `anthropic-efs-<role_digest>-<role>`.